### Raised the deployment cap, run still paused

*So, slightly puzzled here. A session started by my Managed Agents deployment paused at its $5 cap. I bumped the deployment's budget to $20 expecting it to wake up, and nothing happened.*

That's expected in Claude Managed Agents (beta). A deployment's budget is copied onto a session when the session starts, so a later change reaches only sessions started afterward. Your paused session still holds $5.

To resume it, update that session's own budget. In Python:

```python
client.beta.sessions.update(
    session.id,
    budget={
        "type": "limit",
        "max_list_cost": {"amount": "2000", "currency": "USD"},
    },
)
```

The amount is in cents and must be strictly greater than the session's consumed list cost. An accepted update resumes the work that the budget paused.